After months of calls with suppliers, a procurement lead wonders what Claude would have to work from if he connected a meeting tool to it. Would it be only a word-for-word record of what was said, or something more?

Grain's listing in the Claude marketplace answers this with the term "AI Meeting Data Layer". By Grain's description, this is what Grain builds from the meetings it captures and transcribes, and it has three parts: transcripts, notes and enriched context. The listing says that Claude uses this layer to power the user's work. For the procurement lead, the material behind a request about his supplier calls would therefore include notes and enriched context along with the transcripts. He can get started by choosing "Add to Claude" on Grain's marketplace page.